Managed Agents on Amazon Bedrock offers permission policies in beta for all models, with defaults particular to that platform. If a request sends an agent toolset or an MCP toolset with no permission policy, the toolset gets `auto`, under which the server determines whether to allow a call, deny it or ask you. Where `auto` isn't available, the toolset gets `always_ask`, and each call waits for your approval.